**Will the weekly outside counsel run warn me if a serious matter has no law firm on it at all?**

It will. The run summary written by the `/oc-status` skill, in the litigation-legal plugin of Anthropic's claude-for-legal repository, ends with an Anomalies section. Its first item lists matters that have no outside counsel assigned, and any of those rated high or critical risk are flagged. Its second item lists matters that do have outside counsel but lack an email address in the matter log. Reading that section after each run shows you the gaps in the portfolio data as well as the unstaffed high-stakes matters.